A budget spreadsheet at a comic-book publisher models its Claude-linked Amazon S3 bucket as leveling off, on the theory that every file written is eventually removed. The developer who built the sheet needs to know where the theory breaks.

With customer-owned storage for Enterprise Frontier Safeguards (EFS, in beta), two of the exceptions are these, and no lifecycle rule in the setup files deletes either kind of object:

- **`slab-manifest/`:** Anthropic's software never deletes anything under this prefix, so the objects accumulate.
- **`slab/`:** Anthropic looks through each day's objects for ones to delete, but only for a limited number of days. Whatever it hasn't deleted by then remains.

The developer should leave these objects alone while a workspace uses the bucket. If the publisher can't keep them, it contacts its Anthropic account team, unless it is deleting the storage destination.